An MCP server can see two keys, `com.anthropic/tool-search` and `com.anthropic/code-mode`, in the `_meta` of `tools/list` requests coming from Claude Code. They signal that tool search or Code Mode is on, and Claude Code may include them even when nobody asked for them. To omit both keys, a user on v2.1.333 or later sets `CLAUDE_CODE_MCP_TOOL_DISCOVERY` to `0`. The opposite value, `1`, sends the signal to most MCP servers, though not all. A value placed in project or local settings has no effect, so the example uses the shell.

```bash
export CLAUDE_CODE_MCP_TOOL_DISCOVERY="0"
claude
```